The backend of a multiplayer chess site is written in Rust, and a developer wants Claude to call a move-analysis function while commenting on games. A colleague's TypeScript prototype got by with one helper that ran each function call and sent the result back, and the developer is hunting for the Rust equivalent.

That helper is the tool runner, a beta SDK feature that runs tools when Claude calls them, handles the request/response cycle, and manages conversation state. It is available in the Python, TypeScript, C#, Go, Java, PHP, and Ruby SDKs. The Rust SDK doesn't have one.

Rust code uses the manual loop instead: the application itself handles tool calls, tool results, and conversation management. The manual loop is also the option for human-in-the-loop approval, custom logging, or conditional execution, so the chess site could decide in its own code when an analysis runs.